# Worked Example: Reading the Money on One Skill Row

An admin on a Claude Enterprise plan calls the Claude API's Get Skill Usage endpoint, `GET /v1/organizations/analytics/skills?date=2026-07-15`, using a key with the `read:analytics` scope. One ungrouped row contains these illustrative values (other fields omitted):

```json
{
  "attributed_list_price": "48200",
  "estimated_overage_spend": "1250",
  "currency": "USD"
}
```

**Step 1: convert the units.** Each amount is a decimal string in the minor unit of `currency`, which is cents for USD. The overage is $12.50 and the list-price value is $482.00. `estimated_overage_spend` can include fractional cents, so a decimal parse is safer than an integer one. `currency` is an uppercase ISO-4217 code, "USD" whenever either amount is present and null when both are null.

```python
from decimal import Decimal

def dollars(amount):
    return None if amount is None else Decimal(amount) / 100
```

**Step 2: understand the gap.** `attributed_list_price` values the member requests attributed to the skill at rate-card prices, with no discount, whether or not seats paid for them. `estimated_overage_spend` counts only overage, so usage inside included seat allowances contributes $0 to it. Heavy seat-covered use can therefore produce a large list price beside a small overage.

**Step 3: note what each leaves out.** The $482.00 covers Claude Code, Cowork and Office Agent only. claude.ai chat lacks request-level attribution, so it adds nothing here; a `chat` product row would show null, as would an ungrouped row with no attributable usage. The $12.50 can include chat, approximated proportionally to skill-invoking messages, alongside request-level attribution for the other three products.

**Step 4: label both.** The $12.50 is an estimate rather than a billing number, and the $482.00 does not tie to billed spend or the organization's spend reporting.